Every certificate and token on your Claude Enterprise MCP tunnel is accounted for, yet calls are failing because your own certificate authority (CA) was revoked. They will keep failing until a replacement CA is in place. Check whether a connect token leaked, because deploying new connect tokens has to come first in that case. After that, the Owner asks the engineer who runs the stack to carry out the procedure named "If the CA was revoked."